DevOps engineer Anselm wrote a health check that searches the printed text of `claude plugin list` for words like "disabled", to spot Claude Code plugins whose required helpers are missing or outdated. Matching sentences makes the script fragile.

Claude Code offers structured output for this purpose:

```shell
claude plugin list --json
```

Plugins with problems carry two fields. `errors` holds the messages, and `errorDetails` gives a `type` for each one. Two types cover the common dependency failures:

* `dependency-unsatisfied`: the dependency is not installed or is disabled. This includes the `@synced` case, where a same-named plugin loaded from a claude.ai account doesn't meet a marketplace dependency of a plugin that doesn't load from claude.ai.
* `dependency-version-unsatisfied`: the dependency is installed, but its version is outside the declared range.

Anselm rewrites the check to branch on `type` and to print the text from `errors` in its report.